Switching off a single tool, web search for instance, does not require removing the whole agent toolset from a Claude Managed Agents agent. The Go SDK's beta toolset struct accepts per-tool settings, and an entry with `Enabled: anthropic.Bool(false)` disables the tool it names.

```go
toolset := &anthropic.BetaManagedAgentsAgentToolset20260401Params{
    Configs: []anthropic.BetaManagedAgentsAgentToolConfigParamsUnion{
        {OfWebSearch: &anthropic.BetaManagedAgentsWebSearchToolConfigParams{Enabled: anthropic.Bool(false)}},
    },
}
```

Web fetch is disabled the same way, using `OfWebFetch` with `anthropic.BetaManagedAgentsWebFetchToolConfigParams`. The slice that receives such entries is `Configs`.